**Browser use tool results consume tokens**

The browser use tool (`browser_toolset_20260801`) on the Claude API costs more than its toolset definition overhead, because the tool results an application returns consume tokens too. Screenshot and zoom images in those results are billed as image input. Text results count as well, including accessibility trees, page text, and console or network entries. A cost estimate for a browser agent needs both the declaration and the returned content.